**The `mid-conversation-output-config-2026-07-01` beta header**

`mid-conversation-output-config-2026-07-01` is the beta header for per-message effort on the Claude API. That beta lets a developer add a system message with `output_config.effort` inside `messages`, which changes effort for later turns while preserving the prompt cache. Anthropic listed the header in its Claude changelog on September 1, 2026, and stated that per-message effort works on Claude Fable 5.1, Claude Mythos 5.1, and Claude Opus 5 on the Claude API.

```
mid-conversation-output-config-2026-07-01
```